A stationery wholesaler deploys with Kustomize and installed Claude's link to its order system under the name `orders-link`. The repair commands for a wrong address mention Helm and a name that the team never used, and the developer isn't sure how to translate them.

The steps for correcting a Claude Enterprise MCP tunnel's domain or ID use these defaults unless a step says otherwise:

- **Helm:** commands use `values.yaml` and the name `mcp-tunnel`.
- **Docker Compose:** commands run in the install's deployment directory.
- **Another install name:** it replaces `mcp-tunnel` in every step and command, including in related procedures.
- **Argo CD or `kubectl apply`, including Kustomize:** the Helm instructions apply wherever the tool has none of its own.

So this developer follows the Helm path where nothing is given for `kubectl apply`, and writes `kubectl -n orders-link` wherever a command shows `kubectl -n mcp-tunnel`.